**Q:** Midway through a multiagent Claude Managed Agents session I realized a roster agent needs one more site. The session was idle, so I updated its tools and added the host to `allowed_domains`. The roster agent still gets `url_not_allowed`. What did I miss?

**A:** Your update changed the coordinator's lists. Updating an idle session's tools applies the coordinator's new domain lists to every thread from that thread's next turn, but a roster agent's own lists stay as they were defined at session create. Allow-lists intersect, so if the roster agent has its own `allowed_domains` without the new host, the host stays out of reach. Tightening does work this way: a host removed from the coordinator's allow-list is lost to all threads from their next turn.